**Empty tool list when restricting a connector for a Claude organization**

An Owner on a Team or Enterprise plan may open a connector to block its interactive tools for the organization and see no tools at all. The fix is for the Owner to connect that connector with their own Claude account before setting the restrictions. It is also worth checking the tabs, if the page has them, because the permissions sit under **Tools** or **Configuration**. The page in question is **Organization settings > Connectors**, at https://claude.ai/admin-settings/connectors.